**`default_config` sets the baseline, `configs` sets the exceptions**

`default_config` and `configs` divide the work inside an `agent_toolset_20260401` entry on Claude Managed Agents (beta). This Python entry uses both:

```python
{
    "type": "agent_toolset_20260401",
    "default_config": {
        "enabled": False,
        "permission_policy": {"type": "always_ask"},
    },
    "configs": [
        {
            "name": "web_fetch",
            "enabled": True,
            "allowed_domains": ["help.example.com"],
            "permission_policy": {"type": "auto"},
        },
    ],
}
```

The baseline disables every built-in tool and assigns `always_ask`, which holds calls for approval, to any tool that gets enabled later with no policy of its own. The single `configs` item switches on `web_fetch` with its own domain list and the `auto` policy.